Mitratech Legal, a Claude marketplace plugin for Mitratech TeamConnect, has a group of tools for invoices and approvals. On the invoice side, the group includes `get_invoice_line_items`, `invoice_review_bundle` and `get_timekeeper_rates`. On the approval side, it includes `list_approval_requests` and `get_approval_request`. The plugin's listing shows these five among a longer list of tools.